**The advisor tool and the `thinking` field**

The advisor tool, when included in the `tools` of a Claude API request, limits the reach of that request's `thinking` setting. The setting applies to the executor only and doesn't configure the advisor. A value such as the one below therefore governs how the executor thinks and nothing beyond it:

```json
{
  "thinking": {"type": "adaptive"}
}
```